**Q: If a token expires halfway through a long tool run on my MCP server, I return `401`, right? Our callers are self-hosted Claude Managed Agents.**

Not once the tool is running. The status codes belong before execution: `401` for a missing or invalid token, and `403` for a missing scope. After a tool has started, report any failure as a tool error instead. If you answer with an authorization status at that point, the deployment can send the request again, and the tool runs twice. For a tool that creates a ticket, that could mean a duplicate ticket. Check the token's issuer, expiry, scope, and audience up front, then use tool errors for anything later.